**Q: I re-ran my notebook and assumed uploading a Claude custom skill under the same name would just overwrite it. Instead I got an error saying "already exists". Why?**

Uploading under the same name does not overwrite anything, because custom skills cannot share a display name. The Claude Cookbook custom skills tutorial (October 15, 2025) treats an upload error containing "already exists" or "cannot reuse" as a sign that the name is taken. You can delete the existing skill first, or pick a unique `display_name`, for example by adding a timestamp or version number. In the Anthropic Python SDK:

```python
# Option 1: delete the old skill, then upload again
client.skills.delete(skill_id)

# Option 2: use a different name
client.skills.create(
    display_name="Financial Ratio Analyzer v2",
    files=files_from_dir(skill_path),
)
```

Deleting a skill also deletes all of its versions. Updating the existing skill with a new version is a third option.